**Q: What did Anthropic announce for Claude on May 1, 2024?**

Anthropic announced two updates that day. The first was a new Claude Team plan, a paid subscription that lets a group create a workspace with increased usage for its members and tools for managing users and billing. The second was a Claude iOS app, which all Claude users could download for free from the Apple App Store. Both appeared in one post titled "Introducing the Claude Team plan and iOS app," dated May 1, 2024. Anthropic described Claude in that post as designed to help individuals "and now teams" use its AI models.